# Who owns a Linked billing connection

Linked billing, part of Claude Platform OAuth and in beta on the Claude API, lets an app bill Claude usage to a customer's own Claude organization after the customer approves the app. The resulting link between app and customer is called a connection.

One person clicks through the approval, but the connection is not that person's. It belongs to the customer's entire Claude organization. If an Admin at Acme approves an app in March and leaves the company in June, Acme stays linked.

Ongoing management happens on the **Linked platforms** page in the customer's Claude Console. Any member who holds the Admin or Billing role can see there what the app has cost in the current month and can give it a spend cap. The same member can end the link by clicking the app, clicking **Unlink**, and confirming in the dialog box.

An unlink by the customer is one of only two endings that cause Anthropic to email the customer's Admin and Billing members. That message does not say which member did the unlinking. The other emailed ending is the app's back end closing the connection through the API.

The app's developer hears nothing about a customer's unlink. Anthropic delivers neither a webhook event nor an email to the developer, so the app must check on its own schedule whether each customer is still linked.